If the conversation is compacted during a `/math-proof:siege` run, the math-proof plugin's skill leaves Claude a single memory to recover its place from. That record holds the protocol, the settings, the current phase and attempt counters, plus a log that gains a line with every step. It also notes the cap on each round's wave of workers and, for each wave, the worker type and the final TOTAL counts. Refreshed after each step and reread together with `SKILL.md` whenever Claude loses track, the record is `state.md` in the run directory.